**Verified listing: type, status and address count**

A Verified listing, as opposed to a Community listing, is what a connector needs so that new users can sign up with Claude while adding it. The listing type is only one condition of this beta feature. The same listing must also be published, and it must have one server address. A connector whose listing misses any of these doesn't meet the prerequisites.